Stopping a dream from the command line needs no JSON payload. The curl command below posts nothing but headers to `api.anthropic.com`, carrying the API key in `Authorization` and the beta name `dreaming-2026-04-21` in `anthropic-beta`. It invokes Cancel a Dream in the Claude API's Dreams API (research preview), where dreams are asynchronous jobs that reorganize a memory store.

```bash
curl https://api.anthropic.com/v1/dreams/$DREAM_ID/cancel -X POST \
    -H 'Content-Length: 0' \
    -H 'anthropic-version: 2026-10-21' \
    -H 'anthropic-beta: dreaming-2026-04-21' \
    -H "Authorization: Bearer $ANTHROPIC_API_KEY"
```